Finding investment ideas within one sector is the purpose behind a sample prompt in the Claude plugin marketplace, which reads "Screen for high-conviction investment ideas in the enterprise software sector". It names a sector to search and not an individual company. The prompt is the example that the Equity Research plugin's listing provides for the use it calls Idea Generation.